**What to keep while a bucket is `draining`**

A `draining` bucket is a customer-owned Amazon S3 bucket that Enterprise Frontier Safeguards (EFS, beta) workspaces once used and no longer use. In this state, keep two things in place: the bucket and Anthropic's access to it. Both stay until the delete of the External Storage, Anthropic's record of the bucket, finishes. Some organizations can't perform that delete. In that case, talk to your Anthropic account team before you remove Anthropic's access.